**One thinking configuration, several model generations**

An application that routes some Claude API traffic to Claude 4.5 or earlier models can't send them an adaptive thinking setting. Those models offer a single thinking mode, extended thinking, requested as `thinking: {"type": "enabled", "budget_tokens": N}` where `N` is the budget value. If the shared configuration sends `{"type": "adaptive"}` to one of them, the call fails with status 400, type `invalid_request_error`, and the text `adaptive thinking is not supported on this model`.